Halfway through a long Cowork task that sorts conference receipts, an office manager wonders how much of her plan's allowance is left and how much this one task has used. Her instinct is to ask Claude in a normal message.

A slash command is the better fit. Claude Desktop v1.24012.0 (2026-07-21) added two of them to Cowork tasks:

```
/usage
/cost
```

They show an inline card in the task with her plan limits and the session's usage. Nothing is sent to the model when the card is displayed, unlike a typed question, which goes to Claude as a message. She enters `/usage`, reads the card, and decides whether to hand over the next batch of receipts today or tomorrow.